**True that Claude Opus 4.6 takes 600 images or PDF pages in one request?**

True, as of Anthropic's announcement that 1M context was generally available for Claude Opus 4.6 and Claude Sonnet 4.6. The media limit per request rose sixfold, from 100 to up to 600 images or PDF pages. Check the platform, though. At the time of the announcement, Anthropic listed the expanded media limit as available on the Claude Platform natively, on Microsoft Foundry, and on Google Cloud's Vertex AI. Amazon Bedrock appeared in Anthropic's list of places offering the 1M context window, but it was not named in the list for the higher media limit.